# Worked Example: Joining and Raw-Recording a Zoom Meeting from Linux

The `meeting-sdk/linux` skill in the partner-built Zoom plugin for Claude (anthropics/knowledge-work-plugins) gives a minimal C++ flow in which a bot joins a meeting and starts raw recording, meaning that the bot captures the media itself.

**Step 1: join.** The bot builds a `JoinParam` with the user type `SDK_UT_WITHOUT_LOGIN`. It fills in the meeting number, a display name, the meeting password (`psw`) and the OBF token, which goes in `app_privilege_token`. OBF is one of the two token types, with ZAK, used for external meetings.

```cpp
JoinParam join_param;
join_param.userType = SDK_UT_WITHOUT_LOGIN;
auto& params = join_param.param.withoutloginuserJoin;
params.meetingNumber = meeting_number;
params.userName = "Recording Bot";
params.psw = meeting_password.c_str();
params.app_privilege_token = obf_token.c_str();

SDKError join_err = meeting_service->Join(join_param);
if (join_err != SDKERR_SUCCESS) {
    throw std::runtime_error("join_failed");
}
```

Any result other than `SDKERR_SUCCESS` ends the attempt with `join_failed`.

**Step 2: start recording.** This code belongs in the `MEETING_STATUS_INMEETING` callback. It has three failure points: a null controller, a refused permission check and a failed start.

```cpp
auto* record_ctrl = meeting_service->GetMeetingRecordingController();
if (!record_ctrl) {
    throw std::runtime_error("recording_controller_unavailable");
}

if (record_ctrl->CanStartRawRecording() != SDKERR_SUCCESS) {
    throw std::runtime_error("raw_recording_not_permitted");
}

SDKError record_err = record_ctrl->StartRawRecording();
if (record_err != SDKERR_SUCCESS) {
    throw std::runtime_error("start_raw_recording_failed");
}
```

`CanStartRawRecording()` is consulted first, so `StartRawRecording()` is called only when the check has returned `SDKERR_SUCCESS`.

**Step 3: subscribe to audio.** Once recording has started successfully, the bot hands an audio delegate object to the raw audio helper.

```cpp
GetAudioRawdataHelper()->subscribe(new MyAudioDelegate());
```

The subscription is the last line of the flow and is reached only if none of the earlier checks threw an error.